**Q: Installing skill-creator in Claude Code fails with `Marketplace "claude-plugins-official" not found`. Fix?**

The install command for the skill-creator plugin, which automates skill evaluations, names a marketplace called `claude-plugins-official`, and Claude Code couldn't find it. Add the marketplace first, then run the install again. Enter both at the Claude Code prompt:

```text
/plugin marketplace add anthropics/claude-plugins-official
/plugin install skill-creator@claude-plugins-official
```

Read the error text carefully before applying this, because a similar-looking message saying the *plugin* was not found in the marketplace has a different remedy, which is `/plugin marketplace update claude-plugins-official`.